# Timeline: A project-artifact Page Across a Software Project

Anthropic's project-artifact plugin maintains a living status page for a project. When the workstreams are pull requests (PRs), the page's content depends on how far the work has come.

**Proposal, with no PRs open.** The Workstreams tab carries the planned sequence of PRs in X.Y form (stage number, then parallel PR number), with `next` pills, a pill being a status label. The plugin's skill forbids invented SHAs here. Per-PR detail instead says "no commits yet — fills in once the branch is cut".

**A PR is open and merits more than a table row.** Claude pastes the skill's HTML write-up fragment beneath the Workstreams table. It has parts titled What landed, Verification, Commits and Files, plus a collapsible table of confirmed findings that lists bugs and their fixes. Two commands supply the content:

```bash
gh pr view <n> --json body
git log --oneline <base>..<branch>
```

The first yields the narrative of what landed and how it was verified. The second is needed only when a commit table will appear. During review the pill reads `in review` and uses the `now` class from the template's `.pill.*` CSS.

**Reviews turn up bugs.** A heavyweight project may add a Findings & fixes tab for review or adversarial findings, with earlier rounds folded into `<details>`. It may likewise have an Architecture tab for protos, topology, a file-by-file view and trust boundaries called out as boundaries.

**The PR is merged or verified.** Labels `merged`, `tested ✓` and `verified ✓` all use the `done` class.

**Rollout.** An optional Rollout & rollback tab records the gate ramp, metrics and thresholds, rollback steps, a "goes wrong at 50%" runbook and what "done" looks like.

All three extra tabs are discretionary and appear only when there is real content to fill them.